**How do I stop Claude Desktop asking users to approve settings from our bootstrap server?**

*Hi all, first rollout here. Some of our people get a consent prompt for the config our server sends and others never see it. What decides that, and can I control it?*

The boolean `trustBootstrapDelivery` key controls it, in Claude Desktop 1.26832.0 and later. It skips the consent prompt for bootstrap-delivered settings such as sign-in addresses, inference endpoints, helper scripts, and connectors.

With the key unset, the outcome depends on where the server's address came from: the prompt is skipped only if machine-wide device management set `bootstrapUrl`. On those managed devices, users are asked only when `trustBootstrapDelivery` is `false`. Set the key in an MDM profile or the local configuration file, because Claude Desktop ignores it in the server's response.